`requires_action` can accompany the idle state that follows an `exhausted` error in Claude Managed Agents (beta, Claude API). A `session.error` event whose `retry_status` type is `exhausted` means the turn is dead and the session returns to idle. If a tool call still waits on the client at that point, the session can go idle with `requires_action`, so an `exhausted` status does not show that every tool call is settled.